When integrating a target's ERP and MES systems proves far slower than planned, the synergy case for an acquisition can disappear at the confirmatory stage, after the letter of intent (LOI) is already signed, and the buyer still pays a dead-deal cost. A made-up example puts numbers on this: work scoped at 6 months was quoted by vendors at 14-18 months, and walking away cost $1.8M. The example is Brightline Motion, a fictitious seed memory in the Deal Desk workshop of anthropics/cwc-workshops.